Lucía trains new hires at an accounting firm and needs a short note explaining the first launch of Claude Desktop. The firm uses its own inference provider for model requests, with settings hosted in the Enterprise Admin Console for Claude Desktop 3P. Some staff already belong to another Claude organization.

Her note has three steps:

1. Open Claude Desktop and sign in with your work email address.
2. When the app shows "Your organization's Claude settings have changed. Restart to apply them.", click **Restart**. If you belong to another Claude organization and see **Switch and restart**, click that instead.
3. If the app asks, sign in to the firm's inference provider or gateway.

The third step is separate from the Claude sign-in and appears only when the app asks. Before the note goes out, an administrator should try these steps on a test device.